**Worked example: one user's unlink, as each side sees it**

Priya uses a recipe-planning app that offers Sign in with Claude, a Beta Service whose endpoints, parameters and behavior can change. She approved offline access when she signed in, so Anthropic created a sign-in connection. This is the record of a lasting link between the app and her Claude account, and it lets the app use a refresh token to get new ID tokens without another sign-in.

1. **Monday morning, on claude.ai.** Priya tidies up her account. She opens **Settings > Account**, finds the recipe app under **External apps you signed in to with Claude**, and unlinks it. She needs nothing from the app's developer to do this, and the connection ends.
2. **At that moment, on the app's server.** No message arrives, because Anthropic doesn't notify an app when a connection ends. The app's database still holds Priya's refresh token, although that token stopped working at once.
3. **Shortly afterward.** Her access token stops working within a few minutes. An ID token issued earlier stays valid until it expires, 10 minutes after issue.
4. **Monday evening.** Priya opens the app, which tries to refresh her tokens. The refresh fails with `invalid_grant`. Her unlink is the cause, and this error is the app's first sign of it.

For roughly half a day, the app's stored state was out of date. A refresh token in storage shows only that a link existed when the token was saved.

The unlink is permanent. If Priya wants the link back, she signs in and approves offline access again, which makes a new connection. Her `sub`, the user identifier in the ID token claims, stays the same, and unlinking doesn't block her from signing in.